`dangerously_scan_external_branches` is an input of the Claude Security GitHub action. Set to `true`, it lets the action go on for every pull request branch that is in another repository, such as a fork, instead of failing the job. The plugin's CI guide does not encourage it and says to use it only if a person with write access trusts the submitter. The guide prefers that this person read the change and open a pull request from a branch of your own repository.

```yaml
        with:
          dangerously_scan_external_branches: true
```